Fatima is writing a Rust chatbot for a bike-repair shop. Its answers should be a few sentences long, so she plans to set a very small limit on output length, sized to fit only the visible answer.

That sizing leaves something out. The Messages API parameter `max_tokens` caps the model's thinking and its reply together, and `claude-haiku-5-5` may think before answering. The value has to leave room for both.

The Rust version of the Model Context Protocol (MCP) tutorial "Build an MCP client" (docs version 2026-07-28) uses these constants:

```rust
const MODEL_ANTHROPIC: &str = "claude-haiku-5-5";
/// The model may think before answering, and max_tokens caps thinking
/// plus the reply, so leave room for both.
const MAX_TOKENS: u32 = 10000;
```

Fatima can start from 10000. If she picks another number, it must cover thinking as well as the short answer she wants.